The Ruby and Swift SDKs for the Model Context Protocol (MCP) were both listed as N/A in the survey of resource-not-found error codes in proposal SEP-2164, created on 2026-01-28. Neither defined a code for a missing resource. The Ruby SDK left that decision to the server implementor, and the Swift SDK had no built-in handler. The other 8 SDKs in the survey had built-in resource handling and returned a specific code.